When someone working in claude-for-legal's regulatory-legal plugin asks to "add a regulator", "update my watchlist" or "edit my threshold", the request is for an adjustment to an existing regulatory profile. The more general "change my [thing]" and the single word "customize" signal the same intent. Anthropic's plugin assigns all of these requests to the skill `/regulatory-legal:customize`, which takes as its argument a profile section name or a description of what the user wants changed.